**Q: How many tools come with the Definely plugin for Claude, and what areas do they cover?**

Twenty. Definely, listed in the Claude marketplace as "structured contract review tools for legal teams", shows 20 tools, which can be sorted into six groups:

- Document structure and text retrieval: 5 tools, such as `get_document_table_of_contents`
- Defined and undefined terms: 3 tools, such as `get_list_of_defined_terms`
- Cross-references: 2 tools, such as `find_cross_references_in_this_section`
- Vault search: 5 tools, such as `find_precedent_in_vault`
- Proofing and issues: 3 tools, such as `get_issues_list`
- Upload and preparation: 2 tools, such as `definely_upload_document`

The listing itself presents the tools by name in one flat list.